**Q: I'm a frontend developer handed a commerce-agents backend. What exactly am I supposed to render, and is there a starting point?**

Your app renders the agent's event stream. In `anthropics/commerce-agents`, `examples/web-shared/protocol.ts` mirrors the event list in `commerce_common/streaming.py`, and `turn.ts` shows a `ui_partial` event being replaced by its `ui` event. Cards correspond to the components in the role's `PRESENTATION_COMPONENTS`, defined in `enrichment.py`, and the payload model in `tools/presentation.py` serves as the card's props. `present_suggestions` renders as chips on the composer. According to the `/scaffold-commerce-agent` command, a project without a frontend starts from the `examples/retail/` web apps over `examples/web-shared/`. Run this in `examples/`:

```bash
npm ci
```